**Which add-on breaks a Claude request for cited answers?**

Imagine a job that answers questions about hundreds of reports, with quoted evidence for each answer. On the Claude API, the developer can submit that work through batch processing, measure it with token counting and reuse report text through prompt caching, all while keeping citations enabled. Adding a strict JSON schema for the reply is the step that fails: the API responds with a 400 error, because that schema feature, structured outputs, cannot be used with citations.